**What lands in an EFS bucket on Google Cloud, and what stays away from EFS**

When a company serves Claude to its own end customers from a Google Cloud project, it is a platform in the vocabulary of Enterprise Frontier Safeguards (EFS). The feature, in beta and labeled Preview by Google Cloud, puts retained prompts and responses in a Cloud Storage bucket within the platform's own project.

The platform defines that bucket in `main.tf`, using a Terraform module supplied by Anthropic. Two settings in the module block describe what is stored and where:

```hcl
contents = "records_transcripts_cases"

buckets = {
  us = {
    name           = "YOUR_BUCKET_US"
    location       = "us-west3"
    endpoint_group = "us"
  }
}
```

The `buckets` map has an entry for each chosen region, a region being a group of endpoints. A bucket's name has to be unique worldwide, and neither it nor the location can be altered after creation.

The `contents` line should remain in the file, since it is what lets the platform review possible misuse. With it, the bucket receives three kinds of data:

1. Records, which are encrypted copies of prompts and responses.
2. Safety Cases.
3. Text copies, in readable form, of prompts and responses that were flagged.

Some work sits outside EFS. Batch prediction is not covered. Traffic that includes protected health information (PHI) must not use EFS, and holding a Business Associate Agreement (BAA) with the cloud provider makes no exception. A BAA with Anthropic has a wider effect: for a company that has one, EFS is not currently available to its organization on Claude models on Google Cloud (Google managed).